# Code Review: The Application Side of a Claude Calculator Tool (Python)

Under review is the code that executes a custom tool for the Claude API, as written in the Claude Cookbook recipe "Using a calculator tool with Claude" (April 3, 2024). Claude only asks for a calculation; these functions perform it.

```python
import re

def calculate(expression):
    expression = re.sub(r"[^0-9+\-*/().]", "", expression)
    try:
        result = eval(expression)
        return str(result)
    except (SyntaxError, ZeroDivisionError, NameError, TypeError, OverflowError):
        return "Error: Invalid expression"

def process_tool_call(tool_name, tool_input):
    if tool_name == "calculator":
        return calculate(tool_input["expression"])

tools = [{
    "name": "calculator",
    "description": "A simple calculator that performs basic arithmetic operations.",
    "input_schema": {
        "type": "object",
        "properties": {"expression": {
            "type": "string",
            "description": "The mathematical expression to evaluate (e.g., '2 + 3 * 4').",
        }},
        "required": ["expression"],
    },
}]
```

**Must change before production: `eval()`.** The string being evaluated was written by the model. The recipe itself labels this bad practice and keeps it only for demonstration. It recommends a safer alternative, such as `ast.literal_eval` or a math parser. The warning stands even though the regular expression runs first.

**Understood: input filtering.** The `re.sub` call deletes everything except digits, the operators `+ - * /`, parentheses and periods.

**Approved: failures become text.** Five exception types are caught: `SyntaxError`, `ZeroDivisionError`, `NameError`, `TypeError` and `OverflowError`. An input like `1 / 0` therefore yields "Error: Invalid expression", and that string goes back to Claude as the tool result. Successful values are also strings, through `str(result)`.

**Approved: the dispatcher matches the definition.** A tool definition has a `name`, a `description` and an `input_schema` that declares its arguments. `process_tool_call` branches on the same name, `calculator`, and reads the `expression` key, which the schema types as a string and lists under `required`. Renaming either one in the definition means updating the dispatcher too.